Producing many on-brand images, PDFs and videos from a single design is the job that Orshot was built for. The user creates a template one time and then supplies fresh data whenever another output is needed. Template design can take place in the Orshot studio, or it can be done via Claude. Orshot, which has a connector listed in the Claude marketplace, describes itself as an API for automated image, PDF and video generation from templates.